An operator who once restored a database backup and lost some sessions in the process has an extra task before upgrading self-hosted Claude Managed Agents on Kubernetes from 0.16.0 or earlier. The same goes for anyone who deleted sessions but still wants their files. Anything worth keeping should be copied during the time that the old release is up, since the upgrade can permanently delete those sessions' `/workspace` volumes.